**A 500 ms delay and two checks: rendering existing videos after a late join**

About 500 ms should pass after joining before a Zoom Video SDK web app renders the videos of people already in the session. Two checks then filter the user list. `user.bVideoOn` must be true, meaning video is enabled, and `user.userId` must differ from `client.getCurrentUserInfo().userId`, which skips the local user. Each user who passes gets `stream.attachVideo(user.userId, VideoQuality.Video_360P)`, and the returned element goes into that user's own container. The partner-built Zoom plugin's Video SDK Web reference packages these steps in a function called `renderExistingVideos`.